**Design note: what differs between organizations in the new Claude Organization settings menu**

The new Organization settings menu for Claude Team and Enterprise plans does not look identical everywhere. Anyone giving directions to a person in another organization should allow for the variations described here.

*The name of the fifth section.* Pages are grouped under Organization, Spend, People, Products, and Library. Some organizations see Plugins or Libraries where others see Library. An instruction such as "open Library" may need to be read as "open Plugins" or "open Libraries."

*Whether Home exists.* Home is a page that some organizations have and others lack. Its presence has two visible effects. The first is placement: Home appears above the sections in the menu. The second concerns notifications and requests. Without Home, you see them by selecting the bell at the top of the page. With Home, they are shown on Home instead.

*Whether a History page exists.* An organization that has History will find it in the Spend section under a new name, Billing history. An organization without a History page has no such entry.

*Whether "Back to app" is shown.* This option returns you to Claude and sits at the bottom of the menu, but directions should say to select it if you see it.

Directions that hold across organizations state the condition along with the step, for example: "If your organization has Home, look there for requests; otherwise, select the bell."